# Troubleshooting: the Claude Desktop on 3P status line doesn't appear

**Symptom.** You set `sessionStatusLine` for Claude Desktop on third-party (3P), version 4.4212.0 or later, but no line from your program shows above the message box.

**Has the app been restarted?** Quit Claude Desktop and reopen it. Then open an existing session, or start a new one and send a message in it.

**Is the key in the right place and format?** It belongs in the configuration source that holds your other keys. A macOS profile or the Windows registry needs the value written as a JSON string.

**Is an approval pending?** When a bootstrap server delivers the key, it takes effect only once the user approves it in a dialog, unless the device trusts that server's values without prompting.

**Does the key contain `platformOverrides`?** That field gives Windows (`win32`), macOS (`darwin`), or Linux (`linux`) its own `command`. A version older than 4.16336.0 rejects the whole key because of it and shows nothing. Remove the field until all devices have updated. Keep the top-level `command`, which is required in every case. In a macOS profile, a Windows registry policy, or the Linux configuration file, `command` should be the only field.

**Is the program in an allowed location?** On macOS and Linux, check that root owns the file and each parent folder, that group and others have no write access, and that the path isn't under `/home`, `/net`, or `/Volumes`. On Windows, the file has to be under `Program Files` or `Program Files (x86)` on the drive that holds Windows.

**Does the program work the way the app starts it?** Claude Desktop passes no arguments, opens no window, and runs it as the app's user. After 10 seconds it stops the program and whatever the program started.